A developer building a study app for business students notices something odd in her logs. Claude's replies to geography flashcards contain no reasoning, while replies to pricing exercises contain plenty. She suspects that a setting is being dropped on some calls.

Nothing is broken. With adaptive thinking on Claude Platform, Claude weighs how complex the input is and whether reasoning would improve the answer. A factual question can come back with no thinking block, the part of the response that holds reasoning, while a multistep problem gets a long one.

One test at the default effort shows the spread. A question about a capital city took 0–6 thinking tokens, and a pricing problem with two options took 90–163. Those numbers come from a single test. She can keep `thinking` set to `{"type": "adaptive"}` for both card types and expect the amount to vary with the question.